**Defining tools with the MCP Python SDK**

The Python SDK for the Model Context Protocol (MCP) lets developers build MCP servers, which expose tools for connecting Claude to external services. Tools are defined with decorators, together with Field descriptions and type hints. This approach replaces writing JSON schemas manually. Tools for reading and editing documents in a document management system are one example of what can be implemented this way.